`mount_path` can be set or left off when an uploaded file is attached to a Claude Managed Agents (beta) session as a `type: "file"` resource. If it is set, it should be an absolute path, which is rooted under `/mnt/session/uploads/`, and missing parent directories are created automatically. If it is left off, the file is named by its Files API ID and appears at `/mnt/session/uploads/<file_id>`. This TypeScript entry omits it:

```ts
{ type: "file", file_id: file.id }
```